During a late shift, an on-call engineer found a Claude Code token in a chat message and revoked it by pasting the token itself. The next morning his colleague Dana checks the record and sees a credential kind that doesn't match what she expected. She wonders whether the wrong thing was cancelled.

The mismatch alone does not show a failure. In the Claude Compliance API feed (`GET /v1/compliance/activities`), the `claude_code_credential_revoked` activity records a revocation submitted as a pasted credential by that credential's unique identifier, in the `jti` field. For pasted credentials, `credential_type` is best-effort and may be inaccurate. The recorded `jti` and the revocation itself are unaffected by that inaccuracy. Dana should confirm which credential was revoked by matching `jti` and treat `credential_type` as a hint in this case.